**Q: Read AI in Claude: paid Read AI plan only, correct?**

That's not correct. The Claude marketplace listing for Read AI, an AI meeting notetaker and meeting intelligence platform, says it "works with free and paid plans." A free plan is therefore enough to connect it. The listing does set one condition, which is that you need a Read AI account. Someone without one would have to get an account before using Read AI to bring meeting notes, transcripts, summaries and action items into Claude, but that account can be on either a free plan or a paid one.